`deny_message_enabled` is an optional boolean or null on the `inference_hooks_config_updated` activity in the Claude Compliance API feed (`GET /v1/compliance/activities`). It records whether the organization has the appended deny message turned on after the change. With it on, the error that users see when the Inference hooks policy blocks a request gains extra text at the end: the administrator-written message, or the built-in default if none is configured. Two situations add no text: the setting is off, or the administrator-written message is empty.